**Got paged overnight. Claude Fable 5.2 started returning 400s right after we shipped history truncation. Outage on Anthropic's side?**

Your deploy is the likelier cause. Claude Fable 5.2 has preserved thinking: the `signature` on each `thinking` block records the top-level `system` prompt, the set of `tools` and every message that came before the block. When you replay the transcript, the Claude API recomputes that record from what you sent and requires a match. Truncation removes earlier messages, so the thinking blocks after the cut stop matching. When the API enforces the check, its default response to a mismatched block is a 400 error. The same stale block fails again on every later request that replays it, which is why one edit can produce a long run of errors in a single conversation.